A token removed from a Claude API request is no longer there to be billed at a cheaper rate. Imagine a product catalog pasted into each prompt: one estimate counts the saving from deleting it, and another counts the saving from caching it. Adding both would claim the same spend twice. Savings ceilings that compete for identical tokens in this way are called mutually exclusive.